The downloads folder on a film-festival submission server gets wiped weekly, and that is where an intern has just dropped the new package for the screening-notes agent. The same account's shell is set to create files that only their owner can read.

Both details would break a Docker Compose upgrade of self-hosted Claude Managed Agents. The new stack runs from the directory that holds the new archive, so the archive belongs in a permanent directory, not a scratch location.

The second issue is the umask, the shell setting that limits permissions on newly created files. If it is stricter than `022`, the new stack doesn't start. The fix is run before extracting the archive:

```bash
umask 022
```

An account whose umask is already `022` or looser can leave it alone.